**Windows-MCP: customization**

Windows-MCP, the open-source MCP server that connects AI agents to the Windows operating system, is presented in its Claude marketplace listing as "Customizable & Extendable". The listing says that the project's tools can be easily adapted or extended. It names two purposes for making such changes: suiting custom automation workflows and suiting AI integrations.